**Q: New to MCP here. My client needs sampling and elicitation. Since those are optional, can I even count on an SDK having them?**

You can with a Tier 1 SDK. In the Model Context Protocol (MCP) SDK tier system, Tier 1 means fully supported: the SDK implements every non-experimental protocol feature, and that includes optional capabilities such as sampling and elicitation. A Tier 2 SDK is actively maintained but still working toward full specification support, so confirm that it has the capabilities you need. Tier 3 covers SDKs that are experimental, partially implemented or specialized.